**REVIEW.md rules after an /eval-builder run**

`REVIEW.md` is the file in which a developer adds rules for Claude Code's `/code-review` command when tuning it with `/eval-builder`, a command announced in beta on December 14, 2026. Once `/eval-builder` has reported which past bugs `/code-review` would have caught, the developer can write a rule in `REVIEW.md` for the bugs it missed. Rerunning the eval then shows whether the rule helped.